**Q: Our team pinned `mcp` to 1.x because we believed the Python Agent SDK couldn't handle 2.x. Still true?**

No. Version 0.2.140 of the Claude Agent SDK for Python added support for `mcp` 2.x alongside 1.x for in-process SDK MCP (Model Context Protocol) servers, and it widened the dependency to `mcp>=1.23.0,<3.0.0`. You can stay on a 1.x release from 1.23.0 up or move to 2.x.

One reason to move is that tool cancellation on interrupt is supported on mcp 2.x. Annotation naming does not tie you to either line: `claude_agent_sdk.ToolAnnotations` accepts both camelCase and snake_case hint names on every mcp version.